**Few-shot text-to-SQL prompt for Claude: what order do the pieces go in?**

The Python function `generate_prompt_with_examples(schema, query)` in the Claude Cookbook guide "Text to SQL with Claude" (September 23, 2024) uses five parts: a role line, the database schema, the example pairs, the user's question, and an output instruction. "Few-shot" means that the prompt carries sample questions with their SQL answers. The function builds an `examples` string and returns this f-string:

```python
return f"""
You are an AI assistant that converts natural language queries into SQL.
Given the following SQL database schema:
<schema>
{schema}
</schema>
Here are some examples of natural language queries and their corresponding SQL:
<examples>
{examples}
</examples>
Now, convert the following natural language query into SQL:
<query>
{query}
</query>
Provide only the SQL query in your response, enclosed within <sql> tags.
"""
```

The guide sends the result as a user message to `claude-sonnet-5-5` through the Claude API.